**Does PDF input work with the rest of the Claude API, or is it standalone?**

*I run a warehouse system. We receive piles of shipping manifests as PDFs, and I need specific values out of them to feed our inventory code.*

PDF support combines with other features, and two match your setup. For the piles, batch processing handles documents at high volume: the Message Batches API processes many PDFs in one request, through `client.messages.batches.create(requests=[...])` in the Python SDK, where each entry has a `custom_id` and `params`. For the values, use tool use, which lets Claude extract specific information from a document and use it as the inputs to a tool.